**Q: I'm drafting the message to our Anthropic account team to become an EFS platform. What should go in it?**

Send it after your Google Cloud projects are linked. To be approved to offer Enterprise Frontier Safeguards (EFS, in beta) to your customers on Claude models on Google Cloud (Google managed), give the account team three things: your organization's name, whether you'll use your own encryption key, and the number of each project that will call Claude with EFS.

They want the project number, which you look up from the project ID:

```bash
gcloud projects describe PROJECT_ID --format='value(projectNumber)'
```

Run it once per calling project. When the account team asks, accept the EFS terms for customer use.